# Troubleshooting Failures in the claude-code-action Repository

These notes cover common places to look when something breaks in `anthropics/claude-code-action`, the repository for Claude Code Action.

**Tests were started with the wrong tool.** The repository runs on Bun rather than Node, so `jest` is not the test runner. Use `bun test`. The related commands are `bun run typecheck` for TypeScript type checking, `bun run format` for formatting with prettier, and `bun run format:check` for checking formatting.

**No integration tests can be found.** They are not kept here. This repository holds unit tests, and integration testing happens in the separate `install-test` repository.

**A run failed and the phase is unclear.** Read the tracking comment, whose message differs for prepare failures and execution failures. The catch block in `run.ts` decides which kind occurred by using `prepareCompleted`.

**A step ID was renamed in `action.yml`.** Check the outputs section. `execution_file`, `branch_name`, `github_token` and similar outputs reference `steps.run.outputs.*` and must be updated to match.

**`.github/workflows/workflow-hardening.yml` failed.** It has two groups of causes. In the first, a job that runs the Claude Code action or mentions `ANTHROPIC_FEDERATION_RULE_ID` is missing the egress-firewall runner (`ubuntu-24.04-firewall`) or auto permission mode (`--permission-mode auto`). In the second, the network allow list, `.github/egress-firewall.yaml`, is missing, is empty, is not set to `mode: enforce`, or names a host with `*`.

**The hardening check passed on a new workflow.** Review the workflow by hand as well, since a job that calls Claude in some other way is invisible to the check.